**I maintain our onboarding doc, which lists three ways to install Anthropic's `ant` CLI. Which ones need editing for 2.0.0?** We list Homebrew, the release downloads and `go install`.

**Answer:** Only the `go install` entry changes. Homebrew and the release downloads deliver 2.0.0, the first CLI version on Claude API version `2026-10-21`, exactly as they delivered earlier versions. The Go line needs `/v2` in its path:

```bash
# Before
go install 'github.com/anthropics/anthropic-cli/cmd/ant@latest'

# After
go install 'github.com/anthropics/anthropic-cli/v2/cmd/ant@latest'
```

A stale line is easy to miss because it still succeeds. Anyone who follows it gets the latest v1 release, with neither an error nor a warning to tell them so.